"It comes back with a 400 and I haven't even sent a body," a junior DevOps hire tells his lead at a game studio. He is trying to retire the studio's old CI identity provider from their Claude API organization, using the beta Archive Federation Issuer endpoint, `POST /v1/organizations/federation_issuers/{federation_issuer_id}/archive`. A federation issuer is an external OIDC identity provider that the organization has registered as trusted.

The thing to check is whether federation rules still point at it. This endpoint rejects the request with HTTP 400 if any live federation rule, meaning one that is not archived, still references the issuer. A single live rule is enough to block it. He needs to archive those rules first, or recreate them against another issuer, and then repeat the call with his `org:admin` OAuth access token.